**Why the token is missing after creating a vault credential**

A developer who sends a bearer token such as `bearer_exampletoken` to a Managed Agents vault will not find it anywhere in the reply. Sensitive fields of a stored credential are never included in Claude API responses, so the token goes in but is not echoed back. What remains under `auth` is the URL of the MCP server, in `mcp_server_url`, and the type marker. This is the expected result of calling the beta endpoint `POST /v1/vaults/{vault_id}/credentials` with an `auth` of `"type": "static_bearer"`.